**Q: Where can I actually run Claude Managed Agents cloud sandboxes? List of platforms, please.**

Three platforms offer them, each in beta:

- Claude API
- Claude Platform on AWS
- Claude Models on Google Cloud (Anthropic managed)

"Cloud sandboxes" here means environments with `type: cloud`, where every session receives its own isolated sandbox, a fresh Linux container, for the agent to work in. The status is identical across the three platforms, so moving from one to another doesn't take you out of beta. Note the exact name of the Google Cloud offering: it is the Anthropic-managed one. Using the feature requires the beta header `managed-agents-2026-04-01`.